**The Your connectors page in Claude**

"Your connectors" is the page at https://claude.ai/customize/connectors/yours. It lists the MCP connectors that you have added to Claude. An MCP connector is a connection to an MCP server run by an external service, such as a calendar or an issue tracker, and it lets Claude read from that service and act in it.